All forty tests for a shared-calendar agent on the Claude API point at one demo calendar that nobody resets. The agent books, moves and cancels meetings there, and it sometimes leaves notes in event descriptions.

Sharing state between eval trials, where a trial is one run of one test case, causes three separate problems. First, one case's side effects reach another's score: a meeting booked in test 4 fills the slot that test 9 expects to be free. Second, the agent can read hints from an earlier run, such as a note describing how a conflict was resolved last time. Third, results become order-dependent, so running test 9 before test 4 can give a different outcome.

The remedy is isolation. Each case, and each repetition of it, begins from a fresh environment with nothing carried over from a previous trial.